## Adding file uploads without breaking an existing MCP tool

A tool in current use can break if its schema gains an argument for a user's file, because clients that lack the File Uploads and Downloads extension (`io.modelcontextprotocol/files`) have no reliable way to fill that argument. When extending a Claude connector to receive files, leave the established tool as it is and create another one for the upload. The new tool is where the file argument goes, marked with `x-mcp-file` on a top-level object schema. The extension is experimental, so expect breaking changes to it.